Owners using Anthropic's Small Business plugin decide how deliverables reach them. They can keep the default of visual artifacts (styled pages viewed right in place), download DOCX or .md files, have Notion pages or Canva Docs created, or choose "best for the skill" so that each skill selects a format suited to its job. Someone who already has a stored preference and only wants different colors isn't asked again. This six-way choice is Step 4 of the brand-style skill.